Starting an agent run, checking on its progress, managing a queue of cases, pulling up a Clarity process or a Pulse dashboard: each of these Duvo tasks can be done from Claude after the user connects a Duvo workspace. The connection comes from a Claude marketplace plugin whose listing is titled Duvo.